**Moving Explore and Plan to another model by environment variable**

If you chose a subagent model through the environment and the built-in Explore or Plan subagent in Claude Code didn't follow it, a second variable is missing. Those two built-ins aren't affected by `CLAUDE_CODE_SUBAGENT_MODEL` alone. They switch once `CLAUDE_CODE_SUBAGENT_MODEL_FORCE` is set to `1` alongside it, on Claude Code v2.1.257 or later. Forcing has a wider effect too: Claude Code then ignores the `model` field in subagent definitions.